An invoice-categorising job in PHP has run for months on Amazon Bedrock against a model older than Claude 4.7. During routine dependency upgrades, the developer moves the Anthropic package to a 1.x release, and Bedrock stops accepting the job's requests although no application code changed.

The cause is the API version that the SDK sends. Releases 1.0.0 and later of `anthropic-ai/sdk`, the Anthropic PHP SDK, send API version `2026-10-21`. Bedrock accepts that version only for Claude 4.7 and later, so it does not match the older model.

To keep the older model on Bedrock, the developer pins the package to the 0.x line:

```bash
composer require "anthropic-ai/sdk:^0.61"
```

The pin is tied to the model choice. If the job later switches to a Claude 4.7 or later model that the Bedrock client carries, the version sent by 1.x releases is accepted.